The `checkout` tool in Claude Commerce Agents (Anthropic's anthropics/commerce-agents repository) renders the cart, and with that the agent's part is finished; nothing in the repository places an order or takes payment. The checkout card supports three handoffs. If checkout is a route in the business's own app, the card links to it by default and nothing needs implementing. If the platform hosts checkout, `checkout_handoff` returns the URL for the cart. If the business is a marketplace where each seller checks out separately, `checkout_handoff` returns one entry per seller.